Excel's Data Table feature (Data → What-If Analysis → Data Table) is explicitly excluded when one Anthropic skill asks for sensitivity analysis in a discounted cash flow (DCF) workbook. What it wants is plainer: a two-dimensional grid whose rows and columns have headers and whose data cells each contain a regular Excel formula, entered through the Python library openpyxl. The terminology reminder drawing this distinction appears in the `dcf-model` skill, in the model-builder plugin of the anthropics/financial-services GitHub repository.